**Q: We toggle parts of our Claude system prompt with feature flags. The text pieces are all static, so that's cache-friendly, isn't it?**

Static pieces aren't enough; the assembled result is what counts. Consider this Python pattern:

```python
if flag: system += ...
```

Claude API prompt caching keys on the exact rendered bytes up to each `cache_control` breakpoint, so every combination of flags yields a distinct prefix. Requests with different flag settings cannot reuse one another's entries, and the cache fragments further as flags are added. No error reports this.

Keep the system prompt frozen and move the flag-dependent text after the last breakpoint. If a conditional piece isn't load-bearing, remove it.